Opening portal.anthropic.com from a staff-use organization that isn't linked yet can cause trouble, and so can accepting terms from it or asking for zero data retention (ZDR) on it. Any single one of these may prevent it from being linked to the organization that carries customers' Claude traffic. The site is the Verification Portal, and the link at risk is the internal-organization link for the Enterprise Frontier Safeguards (EFS) beta.